A platform engineer joining a large project wants to know how many context files for Claude Code exist in the repository and where they sit, including the ones whose names begin with a dot.

The claude-md-improver skill, part of the CLAUDE.md Management plugin in anthropics/claude-plugins-official, starts with the same question. The skill audits CLAUDE.md files, which give Claude Code its project context, and the first phase of its workflow, Discovery, finds them with one command:

```bash
find . -name "CLAUDE.md" -o -name ".claude.md" -o -name ".claude.local.md" 2>/dev/null | head -50
```

The search starts in the current directory and matches three file names: `CLAUDE.md`, `.claude.md` and `.claude.local.md`. Error output is discarded through `2>/dev/null`, and `head -50` keeps the first 50 lines of results. Each CLAUDE.md file found is then evaluated in the next phase, Quality Assessment.